Conversation state can be held on the server in the Claude API's beta Messages API, and state held this way is known as a Thread. The response keeps the same shape whether or not a Thread is involved. Two parameter types cover it, `BetaThreadCreateParams` and `BetaThreadContinueParams`, and the union of the two is named `BetaMessageThreadParam`.